Get Connector Usage, the Claude API's beta `GET /v1/organizations/analytics/connectors` endpoint for Claude Enterprise organizations (API key scope `read:analytics`), does not serve data in real time. Results are typically available with a 1-day lag, and the lag varies by query. If a requested date is too recent, the error names the latest available day. Numbers that have been returned may also be revised by a few percent over the following days.